**Q: I'm many messages into a chat with Claude and it has drifted far from what I wanted. I've heard you should always stick with the same conversation and steer it back. True?**

Not always. Iterating within one conversation is a good habit, but effective Claude users also know when to start fresh. If a conversation has gone off track, it is sometimes faster to open a new chat with a clearer prompt than to keep trying to redirect the old one. This is a judgment call and not a fixed rule, so weigh whether one specific piece of feedback would fix the problem or whether a better opening prompt would get you there sooner.